**Q: I'm new to Cowork and I'd rather talk than type. Our Enterprise org uses the HIPAA configuration. Do I need to ask an admin before dictating or scheduling a task?**

An Owner doesn't have to turn on either one separately. In a Claude Enterprise organization with the HIPAA configuration applied, voice dictation, transcription, voice mode, and read-aloud are available in Claude Code and Cowork sessions on your own computer (local mode). So are scheduled tasks in Cowork and the Code tab of Claude Desktop that run on your computer. All are covered under the Business Associate Agreement (BAA), so they can process protected health information.

Two limits apply. Cowork and the Code tab themselves must first be turned on by an Owner, and scheduled tasks that run in the cloud are not available under the configuration.